# Reading Claude usage queries as SQL

Engineers who think in SQL can map most parameters of the beta Usage and Cost Analytics API onto familiar clauses. The API does not accept SQL, and the table is only an analogy.

| SQL idea | API equivalent |
|---|---|
| Aggregate with no `GROUP BY` | Omit both `group_by[]` and `time_bucket_width`, and one row totals the range |
| `GROUP BY a, b` | `group_by[]`, at most five dimensions, one row per combination |
| `WHERE x IN (...)` | One filter repeated in bracket notation, up to 100 values, joined by OR |
| `WHERE ... AND ...` | Different filters, all of which must match |
| Truncating a timestamp | `time_bucket_width` of `1m`, `1h` or `1d`, in UTC |
| `ORDER BY metric DESC` | The default: `order_by` ranks the whole range, largest first |
| `ORDER BY metric ASC` | `order=asc` |

As in SQL, filtering does not require grouping, and most groupable dimensions have a list filter. These parameters, added to a date range, give hourly usage for two models in one workspace:

```text
models[]=claude-opus-5-6&models[]=claude-sonnet-5&workspace_ids[]=wrkspc_01JwQvzr7rXLA5AGx3HKfFUJ&time_bucket_width=1h&order_by=time
```

A request counts if it used either model and ran in that workspace.

Time handling needs care. Bucketing does not sort by time: drop `order_by=time` from the query and the hours come back ranked by the metric. With it, the newest hour leads, `order=asc` puts the oldest hour first, and rows within an hour run from largest to smallest.

Nothing fills empty periods either. An hour without usage or cost has no row, and a recent hour may be missing only because its data is still on the way.